**I wrote my proxy handler class for the Zoom Windows Meeting SDK. I assume I register it and then just sleep until detection finishes?**

Sleeping alone is not what the example in the Zoom plugin, a partner-built Claude plugin in Anthropic's knowledge-work-plugins repository, does. It obtains an `INetworkConnectionHelper*`, registers `MyNetworkHandler` (an `INetworkConnectionHandler` subclass whose `onProxyDetectComplete` sets `g_proxyDetected`), and waits in a loop that pumps Windows messages on every pass before sleeping 100 milliseconds.

```cpp
INetworkConnectionHelper* networkHelper = nullptr;
CreateNetworkConnectionHelper(&networkHelper);
if (networkHelper) {
    networkHelper->RegisterNetworkConnectionHandler(new MyNetworkHandler());
    while (!g_proxyDetected) {
        MSG msg;
        while (PeekMessage(&msg, NULL, 0, 0, PM_REMOVE)) {
            TranslateMessage(&msg);
            DispatchMessage(&msg);
        }
        std::this_thread::sleep_for(std::chrono::milliseconds(100));
    }
}
```

This optional step belongs after `InitSDK` and before authentication.